**Notebook 02: Observability Agent**

Notebook 02, Observability Agent, was published in the Claude Cookbook on September 12, 2025 as the last of three notebooks in the agent SDK tutorial series at that date. Working in Python with `claude_agent_sdk`, it teaches four subjects: external system integration via Model Context Protocol (MCP) servers, real-time monitoring and incident response, production workflow automation, and scalable agent deployment patterns. Its examples connect the Git MCP server and the GitHub MCP server.